Whether requests go to Microsoft Foundry, to either variant of Claude Models on Google Cloud (Google managed or Anthropic managed), to Claude Platform on AWS, to Amazon Bedrock or Amazon Bedrock (bedrock-runtime), or to the Claude API, reasoning between tool calls has stable status. Claude Haiku 4.5 and Claude Opus 4.5 are the exception everywhere, since they depend on a beta and on deprecated extended thinking. The feature in question is interleaved thinking.